Write-ups from a home-inspection app began stopping mid-sentence after its move to Claude Haiku 5.5, and the usage dashboard no longer matched a spreadsheet built on Claude Haiku 4.5 numbers. The app sends inspector notes and large photos.

Measurements from earlier Haiku models need redoing, for three reasons:

- The same text produces approximately 30 percent more tokens on Claude Haiku 5.5 than on Claude Haiku 4.5, depending on content, so an old `max_tokens` limit might cut off equivalent output.
- Large images count as more visual tokens, which raises cost. A 2,000 by 1,500 pixel image costs about 2.5 times as many as on Claude Haiku 4.5.
- Requests that omit `thinking` run with adaptive thinking.

The developer recounts prompts using token counting with `model` set to `claude-haiku-5-5`, revisits `max_tokens`, and recomputes costs at Claude Haiku 5.5's prices, including its higher prices for long prompts.